**`tools.memory_toolset_20261030.default_config`**

`default_config` under `tools.memory_toolset_20261030` is described in the Anthropic Terraform provider's schema as the "Resolved default configuration for agent tools." It appears in the `anthropic_beta_bedrock_agent` data source, which reads a Managed Agents agent on Amazon Bedrock; the provider is in public beta. The object contains two read-only attributes: `enabled`, a Boolean, and `permission_policy`, the permission policy for tool execution.

```text
tools.memory_toolset_20261030.default_config
  enabled            (Boolean)
  permission_policy  (Attributes)
```